**So Tari is almost entirely Claude-driven, correct? What does it do for teachers?**

Correct. According to Anthropic's case study, 95% of interactions in Tari, Rising Academies' teacher support tool, go through Claude. Tari proactively starts conversations with teachers about lesson planning instead of only waiting for questions. It offers private subject knowledge support, so teachers can get help without risking their professional standing. The tool also maintains conversations across multiple messages and checks in when a user doesn't respond. The case study describes Tari as a judgment-free space where educators can strengthen content knowledge and prepare lessons confidentially.